A team searching its code for model strings that stop working on the Claude API on January 22, 2027 should look for two of them. One carries a date, `claude-opus-4-5-20251101`, and the other, `claude-opus-4-5`, does not. Both identify Claude Opus 4.5, and Anthropic's deprecation notice of November 23, 2026 covered both. After retirement, the Messages API answers requests for the model with a 404 `not_found_error`. The notice recommended replacing those strings with `claude-opus-5-6` or `claude-opus-5-5`.